Juno's founders, a two-person team behind an AI health assistant for people with chronic illness, run five to ten user calls a day. Anthropic's case study on Juno says these calls shape what comes next for the app, whose voice and text agents run on Claude. Co-founder and CEO Marshall Gould and his co-founder both live with chronic conditions themselves.